A fleet maintenance platform uses Claude with the company's own encryption key. While rehearsing an outage in which that key becomes unusable, the on-call engineer asks whether the records of organization activity are tied to the same key.

They are not. Under customer-managed encryption keys (CMEK) on Claude Platform, the Activity Feed, audit logs, and telemetry network traffic such as OpenTelemetry are kept under Anthropic's key. The reason is deliberate: it lets the customer maintain compliance even if the customer's key can't be used. In the outage runbook, the engineer can list these three as independent of the company's key. In the data inventory, the same three belong in the group encrypted with Anthropic's key, apart from covered data such as message content.